**Q: I assume a behavior change in anthropic-sdk-rust needs a test that actually fails on the old code, not just one that passes on the new code. True?**

True. REVIEW.md, the review instructions for the Anthropic SDK for Rust, marks as Important a behavior change with no test that fails before it and passes after. Important is the label the file gives these findings as well as functional bugs.

Reviewers report two other kinds of change at that level. A behavior change that still applies with the pull request's feature switched off is one. The other is a fix made to only one copy of logic that exists more than once in the code.